**How far does a version change ripple?**

*Experienced with Claude Managed Agents, three-level hierarchy: A lists B, B lists C. C gets a new model. What do I touch?*

Each update to an agent in Claude Managed Agents (beta) produces a new agent version, and three things stay on the old one: version pins, scheduled deployments, and other agents that list the agent.

Start with C and move its pins and deployments to the new version. Update B so that its list references C's new version. That gives B a new version too, so B's pins and deployments must move, and A must be updated to reference the new B. Finally, move A's pins and deployments. Repeat the same check for every agent you update along the way.